**Why each person needs a separate account on a Claude Desktop SSH host**

When several people share one login on a remote machine, any of them can read a secret that Claude Desktop's SSH sessions leave there, and so can whoever administers the machine. Each person should therefore have an account of their own on that machine. The secret in question comes from Desktop signing Claude Code in on the remote machine for a user with a Claude account: it is the Claude Code sign-in's credential, which is held on the remote machine.